**Empty file list right after the session goes idle**

*As soon as `session.status_idle` arrives, I list the session's files and sometimes get nothing back. The agent definitely wrote to `/mnt/session/outputs/`. Are my files being lost?*

Timing is the likely cause. In Claude Managed Agents (beta), there is a brief indexing lag of about 1-3 seconds between the `session.status_idle` event and output files appearing in the Files API's `files.list`. A call fired the moment the event arrives can land inside that window.

Retry once or twice if the session-scoped list (the one filtered by `scope_id`) comes back empty. If it stays empty, confirm that the `write` or `bash` tool is enabled, since the agent needs one of them to create output files.